No approval gate is needed for a chain of skills that is read-only from start to finish. That describes the only scheduled chain in Anthropic's Claude for Manufacturing plugin: Chain 3, named "Morning plant pulse (scheduled)". After `data-consolidate` has run, the chain's second step produces the morning production report, and that step is the `daily-production-report` skill.